# Worked example: one API response, two `assistant_response` events

A session runs Claude Code v2.1.332 or later with OpenTelemetry event export configured and response text included:

```bash
export OTEL_LOG_ASSISTANT_RESPONSES=1
```

Suppose one API response contains some text and also a call to `SendUserMessage`, a tool through which Claude writes a message to the user. The call succeeds. Claude Code logs two `claude_code.assistant_response` events.

| Attribute | Text reply event | Tool message event |
| - | - | - |
| `tool_use_id` | Absent | Present, equal to the value on the call's tool result event |
| `response` | The response's text blocks only | The message text from the call |
| When logged | After the API request returns text content | Before `PostToolUse` hooks run |
| `request_id` | ID of the API response | The same ID |

**Telling them apart.** The presence of `tool_use_id` is the test. `request_id` cannot do it: on a tool message event it is the ID of the API response that held the call, and because this response also has text, both events share it.

**Finding them in the transcript.** Claude Code stores the response as one transcript entry per content block. The text reply's `message.uuid` is the last of those entries, the one that the next turn's `parentUuid` chains from. The tool message's `message.uuid` is the entry containing the tool call.

**Variations.** A successful call to Cowork's `mcp__cowork__send_user_message` produces the same kind of tool message event. If response text is not included in the export, no event with `tool_use_id` is received.